`runner.NextMessage(ctx)` drives the Go SDK's beta tool runner for the Claude API, a helper that runs the tools Claude calls. It returns a message and an error. Check `err` first, then break when the message is `nil`, which marks the conversation as complete. Between calls, an assignment to the public `Params` field takes effect on the next API request.

```go
for {
	message, err := runner.NextMessage(ctx)
	if err != nil {
		log.Fatal(err)
	}
	if message == nil {
		break
	}
	runner.Params.MaxTokens = 2048
}
```